The manual update procedure for Claude for iOS follows Apple's own App Store instructions. You open the App Store, tap the "My Account" button or your photo at the top of the screen, scroll down to the pending updates, and tap "Update" next to the app. The managed version for Enterprise plans, Claude for Intune, is an exception when the organization installed it through Intune, since the IT team then controls when it updates.